**Block a host for one Slack channel only**

*One of our channels shouldn't call a certain API, but the rest of the company uses it through Claude Tag every day. How do I block it just there?*

Scope the block through its bundle. A domain block covers the channels that its bundle applies to, so putting it in a widely applied bundle would affect all those channels. Add the block to a bundle that applies only to that channel, or only to one workspace if that's the scope you want. The bundle's **Where it applies** list shows its reach. If another bundle allows the same host, check Claude Tag's rules for allowed and blocked domains to see which entry wins.